A video game studio runs three workspaces on Claude Platform: dialogue tools, player support, and internal prototypes. After attaching its own encryption key to the player support workspace, the studio wonders which workspaces now get a record when Anthropic staff view content.

That record is Access Transparency, and attaching a customer-managed encryption key (CMEK) can turn it on. On Claude Platform, Claude Platform on AWS, or Claude Models on Google Cloud (Anthropic managed), it turns on only for the workspace that receives the key. Here that is player support; this attachment does nothing for the other two.

Claude Enterprise behaves differently: attaching a key turns Access Transparency on for the whole organization, but content in claude.ai isn't covered. A separate rule applies first to an organization that offers Enterprise Frontier Safeguards to its customers and carries their traffic, where it turns on one workspace at a time.